**Briefing: preparing a Zoom App for Marketplace security review**

The partner-built Zoom plugin in anthropics/knowledge-work-plugins includes a Zoom Apps security guide with a ten-item review checklist:

1. All OWASP headers are set on every response.
2. HTTPS is enforced, with no HTTP endpoints.
3. OAuth flows use PKCE (Proof Key for Code Exchange).
4. The `state` parameter is validated on OAuth callbacks.
5. Tokens are stored server-side, never in the frontend.
6. Token refresh is implemented, since tokens expire in 1 hour.
7. Cookies carry `SameSite=None; Secure`.
8. The Content Security Policy allows `frame-ancestors zoom.us *.zoom.us`.
9. No sensitive data is logged to the console in production.
10. All secrets come from environment variables, with no hardcoded credentials.

**Detail for item 1.** The guide says Zoom's review requires five headers. `Strict-Transport-Security: max-age=31536000` forces HTTPS for 1 year, and `X-Content-Type-Options: nosniff` prevents MIME type sniffing. `Content-Security-Policy: frame-ancestors 'self' zoom.us *.zoom.us` lets Zoom embed the app. `Referrer-Policy: same-origin` limits referrer information, and `X-Frame-Options: ALLOW-FROM zoom.us` provides legacy frame control.

**Detail for item 2.** The minimum protocol version is TLS 1.2, and HTTP redirects to HTTPS. A self-signed certificate will fail, so a valid SSL certificate is needed. Developers working locally get HTTPS automatically from ngrok.

**Outside the checklist.** The guide separately states the principle of least privilege: an app should request only those OAuth scopes and SDK capabilities that it actually needs.